How should "a conversation" be modeled? The developer of a stage manager's assistant for touring theater companies has a half-drawn database schema and no answer. With Claude Managed Agents (beta), the natural anchor is the session, a running agent instance that holds the transcript. All three chat quickstarts in the `anthropics/claude-quickstarts` GitHub repository tie conversations to sessions, each in its framework's terms:

- The app on Vercel's Chat SDK makes each conversation one persistent session.
- The assistant-ui app uses sessions as its thread list.
- The CopilotKit app maps each chat thread to a managed session through the AG-UI adapter.

For the theater tool, a thread about load-in at one venue corresponds to one session, and a thread about the prop inventory corresponds to another. The chosen framework decides which quickstart to copy.